The TypeScript scaffold in the `build-mcp-server` skill (mcp-server-dev plugin, anthropics/claude-plugins-official) is a minimal remote MCP server whose code sits in `src/server.ts`. Setting it up takes three npm commands: one initializes the project, one installs the runtime packages (the MCP SDK, zod and Express), and one installs the development packages.

```bash
npm init -y
npm install @modelcontextprotocol/sdk zod express
npm install -D typescript @types/express @types/node tsx
```